**I pulled a long-running local session through the Claude Compliance API and the first message is empty. Did the beginning get corrupted?**

Probably not. Check the first message's `provenance`. The endpoint `GET /v1/compliance/apps/sessions/local/{local_session_id}/messages` enforces retention when you read: any turn at or before the child organization's retention boundary is never returned. If a session straddles that boundary, with some turns before it and some after, the transcript starts with a single placeholder standing in for all the older turns. Its `provenance` looks like this:

```json
{"type": "content_unavailable", "reason": "retention_elapsed"}
```

The placeholder's `content` is empty. You get one leading placeholder, not one per missing turn, and the retained turns follow it.